Six values describe how Claude is configured for a connected Slack workspace: whether it is on (`enabled`), where sessions run (`environment_id`), its handling of guests (`guest_policy`), its `instructions`, its `model` and its `reply_mode`. The Anthropic Terraform provider exposes them, read-only, in the `settings` block of `anthropic_beta_claude_tag_slack_workspace`. To trace any one of them to the settings level that supplied it, look in the companion block, `sources`.

```hcl
output "enabled_level" {
  value = data.anthropic_beta_claude_tag_slack_workspace.main.sources.enabled
}
```